Marisol runs the data team at a small logistics company. Her scheduled workflows run in Prefect Cloud, and she wants Claude to look at them with her. Her concern is that a casual question in a chat might end up changing something that the warehouse depends on.

The Prefect plugin fits what she needs. It is listed in the Claude marketplace with the tagline "Inspect Prefect workflows," and it connects Claude to Prefect Cloud so that workflows can be inspected. According to the listing, its hosted tools are read-only: they read information from Prefect Cloud and do not write to it, so any change to a workflow is still hers to make elsewhere.

To set it up, Marisol opens https://claude.com/marketplace/plugins/prefect, selects "Add to Claude," which opens in a new tab, and connects Prefect Cloud.